How a trial will detect, review and report deviations from its protocol should be written into the protocol itself. The document should also state that deviations are not allowed, except where the investigator agreement includes such a statement, and it may optionally set out provisions for approving deviations. These are the drafting instructions under heading 10.1.10, "Protocol Deviations," in the NIH/FDA-oriented protocol template of the clinical-trial-protocol skill, found in Anthropic's anthropics/healthcare GitHub repository.